**Q: Where do I turn on email sending for the Microsoft 365 connector? I'm the admin of our Claude Team plan.**

On Team and Enterprise plans, go to Organization settings > Connectors, find "Microsoft 365," and pick a setting for each write tool: Always allow, Needs approval, or Blocked. Write tools are the ones that let Claude send email, manage calendar events, create and update files, and send Teams messages. Each change takes effect as soon as you save it.

Enterprise plans can also enable write tools for just a subset of users through custom roles. If your tenant consented before write tools or the Teams write tools launched, a Microsoft Entra Global Administrator must first approve the updated permission set, or the write tools won't activate.